**I assumed sessions were throwaway, like a request that vanishes once it's answered. Is a Managed Agents session with async tools ZDR eligible, then?**

That assumption doesn't hold. A session in Claude Managed Agents is a stateful resource, and its transcript stays stored until you delete it. Async tools, the beta feature that lets the agent keep working while tool calls run, are listed as not eligible for zero data retention (ZDR).

One exception exists: self-hosted Managed Agents under Legacy ZDR. Both parts of that condition matter, since the exception names self-hosted use and Legacy ZDR together. Outside that case, treat the feature as not eligible. If you no longer want a session's transcript kept, deleting it is a step you have to take yourself.